Priyanka runs IT for a small design agency and has a terminal open, an Anthropic API key in hand, and no wish to write a program. She only needs to see which key configurations her organization has, and she isn't sure where in the request her credential belongs.

One curl command against the Claude API's beta List External Keys endpoint does the job. The API key goes in the `Authorization` header as a bearer token, read here from the `ANTHROPIC_API_KEY` environment variable:

```bash
curl https://api.anthropic.com/v1/organizations/external_keys \
    -H 'anthropic-version: 2026-10-21' \
    -H "Authorization: Bearer $ANTHROPIC_API_KEY"
```

The reply lists the external key configs in the caller's organization, newest first, 20 per page by default. This form is for `api.anthropic.com`. Claude Platform on AWS and Google Cloud (Anthropic managed) use different hosts and different authentication for the same listing.